**Can I add a rule to CLAUDE.md without quitting Claude Code?**

Yes, in two ways. `CLAUDE.md` is the markdown file of instructions that Claude Code reads automatically, and during a session you can open `/memory` to edit it directly.

The other route is to ask Claude to "remember" the rule. For example:

```
Remember that all API routes need auth middleware.
```

Claude then appends the rule to the right `CLAUDE.md` for you, so you don't have to open the file yourself. A good time to do this is when Claude has gotten the same thing wrong twice, which signals that a rule is missing.